**Slack in Anthropic's customer case study**

Slack, a Salesforce company, is the subject of Anthropic's customer case study "How Slack, a Salesforce company, unlocks organizational knowledge with Claude." The study profiles Slack as a large software company located in North America and calls it "the agentic work operating system." It reports that Slack teamed up with Anthropic as a key AI collaborator. The Anthropic product listed for Slack is the Claude Platform, through which Slack builds its AI features on Claude models.